**A server whose tools change while Claude Code is connected**

Sunita builds an MCP server, a program that offers tools, prompts and resources to Claude Code, for her company's warehouse system. When an operator selects a different warehouse, the set of available tools changes. Her README tells users to reconnect after every switch, and they regularly forget.

MCP `list_changed` notifications fit this design. They are messages through which a server signals that its list of offerings has changed. Claude Code 2.1.0 (January 7, 2026) added support for them, allowing MCP servers to dynamically update their available tools, prompts and resources without requiring reconnection.

Sunita has her server send a `list_changed` notification whenever the warehouse switch alters its tools, and she does the same if its prompts or resources change. For users on Claude Code 2.1.0 or later, she can remove the reconnect step from the README.